**None of the plugins from our Git-backed marketplace have a creator listed. Did the sync lose data?**

That is expected. The Claude Enterprise Plugins API sets `created_by` to `null` when no creator is recorded, and plugins synchronized from Git are an example of that case.

When a creator is recorded, it takes one of these shapes:

```json
{"type": "user_actor", "user_id": "user_...", "email_address": "..."}
```

```json
{"type": "api_actor", "api_key_id": "apikey_..."}
```

The first is a person working in claude.ai, and its `email_address` might be `null`. The second is an API key. Other actor types might appear as well, so a parser should branch on `type`, tolerate values it does not recognize, and accept a `null` `created_by`.